**Choosing between `setup.sh` and Terraform for Claude apps gateway on AWS**

Claude apps gateway lets developers' Claude Code sessions reach Claude models on Amazon Bedrock through a private endpoint on your network. The `anthropics/claude-code` GitHub repository holds a companion bundle at `examples/gateway/aws` that packages the AWS deployment as code. It has four parts: `setup.sh`, `gateway.yaml.example`, a `Dockerfile`, and a `terraform/` directory. Treat all of it as a working example for customer-managed infrastructure. It is not a supported production deployment, so review and adapt it before you depend on it.

**Pick `setup.sh` for a scripted run.** It executes the provisioning steps of the ECS Fargate track. Two inputs must exist before the first deploy: the Okta OIDC client secret, stored in AWS Secrets Manager, and the ACM certificate. When either is absent, the script skips the ECS and load balancer deploy, names what is missing, and prints the `create-secret` command. Create both and run it again. On finishing, it prints the manual steps still left to you.

**Pick `terraform/` for a declarative definition.** It covers the same ECS Fargate scope in three stages:

1. Run a targeted apply for the Amazon ECR repository.
2. Build and push the image.
3. Run the full apply.

**If your compute is Amazon EKS**, note that both tools provision the ECS Fargate track. The EKS track is set up with `kubectl` and `eksctl` on an existing cluster.

**With either tool, fill in the configuration before building.** Copy the `gateway.yaml.example` template to `gateway.yaml` and replace every `REPLACE_ME`. The template includes the optional keys, commented out.